The tool search tool on Claude Platform is eligible for zero data retention (ZDR), with restrictions that apply to Covered Models. It is a server-side tool run by Anthropic that lets Claude find and load tool definitions on demand. For each call, the tool definitions included in the request are searched in memory, and nothing is stored after the response.